A junior lawyer at a firm that brings injury claims is configuring a legal assistant and wonders whether it will expect him to seek approval from a company's general counsel before discussing settlement. It won't, once he answers plaintiff in the `/cold-start-interview` skill of the litigation-legal plugin, found in the anthropics/claude-for-legal repository.

Under plaintiff framing, risk calibration is about case value, contingency economics, client expectations and statute-of-limitations exposure. The skill describes the limitations period as "a cliff you work against." Demand letters are assertions that the lawyer drafts and sends, and discovery is offensive. Settlement-authority conversations take place with the client rather than with a general counsel (GC) or board. Because he is a plaintiff-side firm associate, one more rule applies to him: partner review replaces GC escalation.